Moving an event from its calendar to another specified calendar in Zoom is a POST request to `/calendars/{calId}/events/{eventId}/move`, and its operation ID is `Moveevent`. A separate need, seeing every instance of a recurring event, is met by a GET to `/calendars/{calId}/events/{eventId}/instances`, named `Instanceevent`. The two operations sit under the events tag of the Zoom Calendar API in the inventory kept by the Zoom plugin in anthropics/knowledge-work-plugins.